`<release-name>-mcp-tunnel` is the prefix that the Deployment, Secret, and Job names of the Claude Enterprise MCP tunnel stack get when the Helm release name doesn't contain `mcp-tunnel`. A release called `tools`, for instance, would produce names that start with `tools-mcp-tunnel`. The standard MCP tunnel commands don't find resources named that way. Keep `mcp-tunnel` in the release name, as `mcp-tunnel-3` does, to avoid the problem.